# How to Rename or Delete One Conversation in Claude

Claude's consumer products let you manage your chat history in three ways: you can give a conversation a new name, you can delete a single conversation, and you can delete several conversations at once. These products include Claude Free, Pro and Max, and the consumer category also covers accounts on those plans when they use Claude Code. This how-to walks through the two actions that apply to one conversation at a time.

Both actions start from the same control, the conversation's name, which is displayed at the top of the screen while the conversation is open.

## Rename a conversation

1. Navigate to the conversation whose name you want to change.
2. Click the name of the conversation at the top of the screen.
3. Choose "Rename" from the options that appear.

## Delete a conversation

1. Open the conversation that you want to remove.
2. Click its name at the top of the screen.
3. Choose "Delete" from the options that appear.

The first two steps are identical in each procedure, and only the final choice differs. Because "Rename" and "Delete" appear among the same set of options, read the label before you click.

If you have many conversations to remove, you do not need to repeat the single deletion for each one. Claude's consumer products also offer bulk deletion, which is done from the Recents list rather than from inside an open conversation.